# Design note: where our agent's tools live

**Context.** Our inventory assistant is built on the Claude Agent SDK. It needs a few tools that we write ourselves, plus several third-party servers that speak the Model Context Protocol (MCP), the open standard for connecting agents to external tools and data.

**Decision 1: our own tools go in an SDK MCP server.** This kind of server lets us define custom tools directly in the application's code. The alternative was a separate server process, and the SDK MCP server removes the need for one.

**Decision 2: third-party servers use the transport that their documentation indicates.** We apply one test to each server. A launch command, such as `npx @modelcontextprotocol/server-filesystem`, means that we configure stdio. A URL means that we configure HTTP or SSE. The SDK MCP server remains the route for tools that we build in code.

**Connection timing.** When an SDK MCP server is registered through an `initialize` control request, it begins connecting as soon as Claude Code processes that request. Anyone reasoning about our startup sequence should count the connection attempt from that moment.

**Context budget.** Adding our tools to those of the third-party servers produces a long tool list, and the definitions of many MCP tools can take up a significant portion of the context window. We rely on MCP tool search for this. It withholds tool definitions from context, then loads only those that Claude needs for the current turn. The Agent SDK enables tool search by default, so this design requires no step to turn it on.